**Should I send a screenshot when asked where the mouse is?**

*My default handler returns an image for anything without arguments. That seems wrong for the mouse location action.*

An image is the wrong reply there. `cursor_position`, a member of the `computer_toolset_20260801` computer use toolset, takes no parameters, so its input is an empty object:

```json
{
  "type": "tool_use",
  "id": "toolu_01Ekh3vqB6yTs2mNc4Rw8pLd",
  "name": "cursor_position",
  "toolset_name": "computer",
  "input": {}
}
```

Reply with a short text result that states the position, for example `X=512, Y=384`. Those numbers must be in screenshot pixels, meaning the coordinate space of the full-display screenshots that your application returns, with the origin at the top left. Route on the member name and `toolset_name` instead of on empty input, since `screenshot` also arrives with `{}`.